Auto mode, one of the permission modes in Claude Code, shows a notice about falling back to billed classifier requests. Version 2.1.327 reworded that notice. It now says that an upcoming release removes the fallback, and that each action the fallback would have checked will be asked about or denied. The 2.1.327 entry changed the text of the notice; the removal was described as coming in a later release.